**Missed the window. The emailed link to my Claude data export is dead and my personal account is already closed. Options?**

Contact Support. That's the route when the download link from closing a personal Claude account has expired or won't open. The link in question is the one Anthropic emails after you choose "Start fresh" and then "Download your data" from your Team or Enterprise organization account. It expires after 24 hours and may work only once, so either limit could explain a dead link. An Owner of your organization may need to reach out to Support for you, so let one know if you can't make the request yourself.